**Where to learn the basics of calling the Claude API**

Getting an API key and making a request are early steps for someone new to the Claude API, and Claude Academy teaches them right after an introductory lesson on accessing the API. The same run of lessons goes on to multi-turn conversations, system prompts, temperature, response streaming and structured data. All of these belong to the module "Accessing Claude with the API", which comes first in the course "Building with the Claude API".